**Q: Before I delegate Claude Tag administration, what exactly will still land on my desk as Owner?**

The Enterprise plan's **Claude Tag Admin** permission leaves these actions Owner-only:

- The **Enable Claude Tag in Slack** switch
- The **Allow direct messages** toggle
- The restriction toggle that controls who can use Claude, labeled **Restrict to roles with Claude Tag access** on Enterprise
- Pairing or disconnecting Slack workspaces
- Channel name patterns and the bundles (sets of credentials, domain entries, repository grants, and plugins) on them
- The **Channels Claude can search** setting

A member you make a Claude Tag admin will have to come to an Owner for any of these. For channels with guests, choosing **Full access** or returning to **Inherit** also stays with Owners.